`option.WithHTTPClient` swaps out the default `http.Client` that the Anthropic Go SDK uses for Claude API requests. Its companion, `option.WithMiddleware`, adds request middleware. One known reason to replace the client concerns timing: the default one waits at most 10 minutes for response headers even when a request timeout is set, so waiting longer means also passing your own client.

```go
client := anthropic.NewClient(
	option.WithHTTPClient(&http.Client{}),
)
```